**Hidden at sign-in** is an option for an identity provider in a Claude parent organization that removes the provider from every sign-in page as soon as it's selected. Users can still sign in from its tile in the identity provider's app dashboard, if the identity provider shows one, and Claude then asks them to confirm their email address. The option is part of split domains, which is in beta on Enterprise plans and Claude Platform for parent organizations enrolled in centralized management.